A people-operations specialist at a game studio guesses at when to nudge new hires who haven't yet joined the studio's Claude organization, and sometimes the reminder goes out too late. The response from the Claude API's Create Invite endpoint (POST `/v1/organizations/invites`) supplies the exact moments. It gives timestamps as RFC 3339 datetime strings, a standard text format for a date and time:

```json
{
  "invited_at": "2024-10-30T23:58:27.427722Z",
  "expires_at": "2024-11-20T23:58:27.427722Z"
}
```

`invited_at` says when the invite was created, and `expires_at` says when it expires. These values are examples, so the reminder job should read `expires_at` from each response and schedule the nudge before that time. A third timestamp, `accepted_at`, uses the same RFC 3339 format for the moment of acceptance and can also be null.